On Monday morning a nonprofit's program director needs to know whether the board agreed to move the fundraiser, and who raised the objection about the venue. He recorded last week's meetings on his Bota device, but he can't remember the exact phrases anyone used, so guessing keywords would be slow.

The Bota plugin on the Claude marketplace is meant for this kind of question. According to its listing, he can ask Claude what was decided, who said what, or what came out of last week's meetings. The search covers his whole Bota recording history and works by meaning, not just exact words, so his question doesn't have to repeat the speakers' wording. The listing also says that the answer comes with the recording it came from, so he knows which meeting to check.